**`instructions` and `pause_after_compaction` on `compact_20260112`**

`instructions` and `pause_after_compaction` are two optional fields of the `compact_20260112` context management edit, which compacts older context automatically in the beta Claude Messages API (`POST /v1/messages`). `instructions` is a string, or `null`, holding additional instructions for summarization. `pause_after_compaction` is a boolean that sets whether to pause after compaction and return the compaction block to the user.

```json
{
  "context_management": {
    "edits": [
      {
        "type": "compact_20260112",
        "instructions": "Keep the list of open tasks.",
        "pause_after_compaction": true
      }
    ]
  }
}
```